**One endpoint for promotion and rollback**

`POST /v1/organizations/plugins/{plugin_id}` is the Claude Enterprise Plugins API call that chooses which version of an organization-owned plugin members are served. Set `served_version_id` to an earlier version to roll back, or to a later one to roll forward. Either way the plugin becomes pinned and reports `served_version_pinned: true`. That state is permanent: no unpin exists, though you can pin again to the same version or a different one.